Niklas Gustavsson, Chief Architect and VP of Engineering at Spotify, explained the company's model choice in Anthropic's case study on the Claude Agent SDK. "Claude has consistently delivered the strongest performance for large-scale code transformation work, which is why it has become our model of choice over the past six months," he said. He added that Spotify had adopted Sonnet 4.5 as its new default, giving as the reason that at that time it led on the metrics that matter for fleet-wide engineering at scale.